An intern on a platform team knows the engineering area of the wiki only by its short code, ENG. The request she is writing asks for that area's ID, and she isn't sure the three letters count.

They don't. In the Confluence v2 API, space IDs are numeric and are not the string key. The confluence-api skill's endpoint reference, part of Anthropic's claude-tag-plugins repository, says to look the ID up from the key through the space list endpoint, using ENG as its example key:

```
GET /api/v2/spaces?keys=ENG
```

`keys` accepts several keys separated by commas. The same endpoint filters by `ids`, by `type` (`global` or `personal`), by `status` (`current` or `archived`) and by `labels`. With the numeric ID in hand, the intern can fill in paths such as `GET /api/v2/spaces/{id}/pages`.